**`claude update` for a repeating tool schema error**

`claude update`, run in your shell, is the step to take for the invalid tool input schema error when Claude Code is older than v2.1.300.

```bash
claude update
```

Before v2.1.300, Claude Code didn't retry a request without the rejected tool's parameters. As a result, the 400 error on `tools.N.custom.input_schema` came back on every request that included the tool.